# Briefing: How the Principles of `/feature-dev` Show Up in Its Phases

**Subject.** The `/feature-dev` command, part of the Feature Development Plugin in the anthropics/claude-plugins-official repository, is a prompt that guides Claude through building a feature in seven phases.

**The five principles.** The prompt names them as follows:
- **Ask clarifying questions** about whatever is ambiguous.
- **Understand before acting**, by first reading and comprehending existing code patterns.
- **Read files identified by agents**, to build detailed context before proceeding.
- **Simple and elegant**, meaning that readable, maintainable, architecturally sound code takes priority.
- **Use TodoWrite** to track all progress throughout.

**Reading what agents find.** Phase 2, Codebase Exploration, applies the third principle directly. The code-explorer agents, which trace existing code on Claude's behalf, must each include 5-10 key files in what they return. An agent's report is therefore a starting point: Claude is instructed to read all of the listed files itself to build deep understanding. It then presents the user with a comprehensive summary of the findings and the patterns discovered.

**Tracking progress to the end.** The TodoWrite principle concludes in Phase 7, Summary, whose goal is to document what was accomplished. Claude's first action there is to mark all todos complete. Its second is a closing summary with four parts: what was built, which key decisions were made, which files were modified, and what next steps it suggests.